An `@` in front of the date in an older model ID is Vertex AI's format, and it becomes a hyphen when code switches to Anthropic's own service on Google Cloud. The same change swaps `AnthropicVertex` for a beta `GoogleCloud` client and adds a project and workspace ID, after first-time setup is done and `roles/claude.user` is granted. Regional and multi-region Vertex AI endpoints have no equivalent, so review data-location needs beforehand. The destination is Claude Models on Google Cloud (Anthropic managed).

```text
Vertex AI:          <model>@<date>
Anthropic managed:  <model>-<date>
```